The `conversation_id` key belongs inside the `open_telemetry` option of the Anthropic Python SDK, the option that configures OpenTelemetry tracing. It can apply to a single Claude API request, since `with_options()` hands back a copy of the client and the request is chained onto that copy. Because the override replaces the whole option, the dict starts from `client.open_telemetry`.

```python
message = client.with_options(
    open_telemetry={**client.open_telemetry, "conversation_id": "conv_42"}
).messages.create(
    model="claude-opus-5-6",
    max_tokens=1024,
    messages=[{"role": "user", "content": "Hello, Claude"}],
)
```